The `!` prefix in Claude Code runs a command outside the Bash sandbox, and that makes it useful for renewing an Anthropic CLI (`ant`) login. With the sandbox on, a sandboxed call can't save a renewed OAuth token, which may force the user to sign in again. Check the `expires` time in `ant auth status`. Once it has passed, the user should first type:

```
! ant models list
```

Running outside the sandbox lets `ant` save the renewed token.